`ArchiveSession` has a single route on Claude Platform on AWS, `POST /v1/sessions/{id}/archive`, which archives a whole session. This IAM action does not extend to session threads; archiving a thread falls under `UpdateSession`. The neighboring actions are equally narrow:

| IAM action | Route |
| --- | --- |
| `CreateSession` | `POST /v1/sessions` |
| `ListSessions` | `GET /v1/sessions` |
| `DeleteSession` | `DELETE /v1/sessions/{id}` |